**I remember a phrase from a OneNote page but not where it is. Can Claude search my notes for it through the local Microsoft 365 connector in Claude Desktop?**

Not by page text, because OneNote has no search over page text. Through the local connector, Claude finds a OneNote page by its notebook, section, title, and date, so give it whichever of those you remember.

Two conditions rule OneNote out altogether:

- OneNote isn't available where the `azureCloud` setting is `us-gov-high` or `us-gov-dod`.
- If the connector's `managedMcpServers` entry has a `sensitivityLabels` list, which blocks content by sensitivity label, the connector refuses every OneNote page.

Reading OneNote also depends on an optional scope such as `Notes.Read` or `Notes.Read.All`, both of which require admin consent and Claude Desktop 19.9903.0 or later.